Ravi maintains a status board at a fintech firm and wants a simple on/off light for each URL that receives Claude API organization events. His first idea was to guess from how recently a delivery arrived.

The endpoint object answers this directly. An organization webhook endpoint, the HTTPS URL registered with `POST /v1/organizations/webhooks`, has a `state` field of type `BetaOrganizationWebhookEndpointState`. It says whether deliveries are sent to the endpoint and takes one of two values, `"enabled"` or `"disabled"`. Ravi maps `"enabled"` to on and `"disabled"` to off. A disabled endpoint still counts toward the organization's limit of 32.

This Claude API feature is in beta and requires the header `anthropic-beta: webhooks-2026-10-07`. Anthropic turns it on for each organization, and it is not available to organizations with HIPAA readiness enabled.